`unavailable` is the `diagnostics.cache_miss_reason` type that the Claude Messages API returns when it can't give a diagnosis of a prompt cache miss. The request itself was processed normally. Among the cases it includes is a request whose `model`, `system` and `tools` match the previous request's but whose other prompt-affecting parameters differ, such as `thinking` or `tool_choice`.

```json
{
  "type": "unavailable"
}
```